**Where Claude writes files during a Claude Desktop on 3P chat**

A user of Chat in Claude Desktop on third-party (3P) can ask for a document, a data file or an HTML artifact and be offered the result for preview or download. Attached files and project folders are read-only, so Claude needs another place to build and revise such output. That place is the conversation's scratch directory, a working directory provided separately for each conversation.